**Claude Mythos Preview: what was it for, and who could use it?**

Anthropic announced Claude Mythos Preview on April 7, 2026 as a gated research preview for defensive cybersecurity work. It was offered as part of Project Glasswing, and the announcement pointed readers to anthropic.com/glasswing for both the preview and the project.

Access was invitation-only. A developer without an invitation could not plan on using Claude Mythos Preview under the terms announced that day, and its stated purpose was defensive cybersecurity rather than general application building.